**A secret shows up in a tool result**

While reading the history of a customer-support agent's session, an engineer spots a long string in a ticket lookup result. It is an access token, echoed back by the ticketing system's MCP server.

In self-hosted Claude Managed Agents, where you run the server yourself, this can happen. An MCP server can write an access token into an answer, such as a tool result, and the Managed Agents server doesn't always remove it.

A token left in an answer joins the session history. From there it reaches:

- your inference provider, the service that answers model calls
- workers, the programs that run the agent's shell and file tools
- your database and its backups
- anyone who can read the session

The engineer should count all of these as places the token has reached, and should not rely on the server to strip tokens from MCP answers.